When a tenant administrator and an organization owner in Claude for Government both write guidance for Claude, members of that organization get only the organization's text; the two are not combined. An owner who wants to keep some of the tenant's wording therefore has to include it in the organization's version. After an edit, each member's following message is the first one affected. This is how **Organization instructions**, under Claude behavior on the **Config** page, works.